To research Medicare Part B coverage from Claude Code, a user needs the plugin `cms-coverage` from the `anthropics/healthcare` marketplace. The marketplace command comes first:

```
/plugin marketplace add anthropics/healthcare
```

The install command follows:

```
/plugin install cms-coverage@healthcare
```

A restart of Claude Code is the third step, and the last is entering `/mcp` to confirm that the server shows as connected. These four steps are the Claude Code setup for the CMS Coverage integration.